**Annotated code: labeling each turn's cache result (Claude Messages API, Python SDK)**

Cache diagnostics compares a request with the one named in `diagnostics.previous_message_id`. Its `diagnostics` response field says whether the request changed, while `usage.cache_read_input_tokens` says whether the prompt cache hit. The function below joins the two for a response from `client.beta.messages.create`. The `high_reads` cutoff is the application's own choice.

```python
def label_turn(response, prev_id, high_reads):
    if prev_id is None:
        return "first turn"                                # (1)

    high = response.usage.cache_read_input_tokens >= high_reads
    if response.diagnostics is None:                       # (2)
        return "cache hit" if high else "match, no entry to read"

    reason = response.diagnostics.cache_miss_reason
    if reason is None:
        return "pending, check next turn"                  # (3)
    if reason.type in ("previous_message_not_found", "unavailable"):
        return "no comparison"                             # (3)

    if high:
        return f"{reason.type}: low impact"                # (4)
    return f"{reason.type}: fix the cause"                 # (4)
```

1. Pairing the signals makes sense only when a real ID was sent. The opening turn passes `null`, always receives `diagnostics: null`, and normally reads zero tokens because it is writing the cache. Nothing there needs troubleshooting.
2. With a real ID, `null` takes its meaning from the read count. Many tokens read is a hit. Few or none means the requests matched and no cache entry was there to read.
3. These branches ignore the read count. A `null` reason is a comparison still in progress, and the two named types mean that none was produced.
4. The remaining types are `model_changed`, `system_changed`, `tools_changed` and `messages_changed`. Paired with low or zero reads, the request changed, and `type` names what to fix. Paired with high reads, which is rare, the change fell late in the prompt and an earlier `cache_control` breakpoint still hit. That case is worth fixing but has low impact.